**Q: If I set up the OTLP endpoint for Cowork and never touch content capture, what gets sent?**

With neither content capture setting configured, current versions of Claude Desktop send metadata only in Cowork's OpenTelemetry events. Content capture is what adds content such as user prompt text, model response text, or tool arguments on top of that metadata.

Metadata-only events still reveal some details. They include `workspace.host_paths`, the paths of the folders a user connects to a task, and neither content capture setting controls that attribute. If folder names can be sensitive, configure your telemetry backend to filter or redact it. The metadata-only default describes current versions of Claude Desktop, and monitoring itself is available on Team and Enterprise plans.